# Nested session, subagent or side chat: telling them apart in Claude Desktop's Code tab

Three features take something outside the main conversation of a Code session, and they behave differently.

**A nested session suits a task that deserves its own session.** Claude starts the task separately, the new session is listed beneath the original in the sidebar, and it reports back to the original. Version 2.42304.0 (2026-10-15) added this for local and SSH sessions outside third-party (3P) deployments, along with a choice in Settings > Claude Code of what happens when you ask for an unrelated task. Version 3.1623.0 (2026-10-20) brought nested sessions to local and SSH sessions in 3P deployments, where each nested session sends its own requests to the organization's inference provider.

**A subagent in a 3P deployment outlasts Stop.** As of v3.1623.0, subagents in those Code tab sessions run in the background, including when Claude requests the foreground, and pressing Stop does not end them. That release also let Claude start a fork of the conversation as a subagent.

**A `/btw` side chat suits an aside that you want next to the work.** Version 2.42304.0 changed `/btw` in local sessions, outside 3P deployments, to open a pane beside the session, with each side chat on its own tab. 3P deployments received side chats in a pane in v3.1623.0.

The main conversation is where you answer Claude. Version 2.42304.0 moved permission requests and questions there from above the message box, again excluding 3P deployments. Version 3.1623.0 gave 3P sessions the same placement for permission requests, questions and suggested tasks, plus Claude's plan, an end-of-turn next-step box and suggested next actions.